When an agent in Claude Managed Agents (beta) finishes a report or a cleaned dataset, the developer needs a way to collect it. The agent should save the result under `/mnt/session/outputs/` in the sandbox, because files written there join the session's file list. Expect a small lag: an output can be listed only seconds after the session turns idle. Both the session-scoped listing and the download go through the Files API.